**We started a Claude Enterprise domain claim last week and verified a second domain today. Will those accounts get picked up automatically?**

They won't. A claim covers only the domains that were verified on your organization at the moment you initiated it. Accounts on a domain verified later aren't notified or migrated as part of the running claim, and only one claim can be in progress at a time.

To migrate the personal accounts on the second domain:

1. Wait for the current claim's 30-day window to end.
2. Verify the new domain if you haven't already.
3. Review the accounts on that domain, then initiate a new claim.

The new claim has its own 30-day window, and its accounts receive the same email and in-product notifications.